**Q: I'm new to Managed Agents. My session just stopped, and the idle event says `requires_action` with a list of ids. What am I supposed to do with those?**

Your agent is waiting on your client. In the Claude API's Managed Agents beta, a `session.status_idle` event with `stop_reason.type` of `requires_action` means the agent is blocked on one or more user-input events, such as a tool confirmation or a custom tool result. `event_ids` holds the ids of the events it is blocked on:

```json
"stop_reason": {
  "type": "requires_action",
  "event_ids": ["<first event id>", "<second event id>"]
}
```

Resolve all of them and the session returns to running. Resolve only some and `session.status_idle` is emitted again with the remainder. Sessions with `async_tools` enabled can resume before everything is resolved. Several idle events can list the same id, so execute each call only once.